**Connect** is the sign-in control a member clicks on a custom connector in claude.ai. For a Claude Enterprise MCP tunnel, an Owner first adds one connector per MCP server under **Organization settings > Connectors**. The member who will test the tunnel then goes to their own connector settings, finds that connector, and clicks **Connect** to sign in. Only after signing in does the member ask Claude to use one of the connector's tools.